**Design note: storing tool result blocks for later Claude Messages API requests**

*Context.* The service keeps conversation history and sends it again in the `messages` array of the Claude Messages API (`POST /v1/messages`). The history includes result blocks from code execution, bash and tool search.

*Decision.* Storage uses a common envelope plus a variant payload. The `code_execution_tool_result`, `bash_code_execution_tool_result` and `tool_search_tool_result` blocks all have a `tool_use_id`, an optional `cache_control` and a `content` object. They differ in what `content` may be:

- Code execution allows three types: `code_execution_result`, `encrypted_code_execution_result` and `code_execution_tool_result_error`.
- Bash allows two: `bash_code_execution_result` and `bash_code_execution_tool_result_error`. The result has `stdout`, `stderr`, `return_code` and an array of `bash_code_execution_output` items with a `file_id` each.
- Tool search allows two: `tool_search_tool_search_result`, with its `tool_references` array, and `tool_search_tool_result_error`. The error has an optional `error_message` and one of the codes `invalid_tool_input`, `unavailable`, `too_many_requests` or `execution_time_exceeded`.

*Rejected alternative.* A flat table with a mandatory `stdout` column cannot hold every variant. Tool search results have no such field. Neither does `encrypted_code_execution_result`, which represents the output and exit code of Python code that Claude ran with the code execution tool. Its standard output is in encrypted form under `encrypted_stdout`, next to `stderr`, `return_code` and a `content` array of `code_execution_output` items that each name a `file_id`.

*Consequence.* Because the encrypted object is sent back in a later request, the store keeps each payload under its original `type` and field names.